Leila teaches a twelve-week programming course and wants every demo in Claude Code to run on the same model version from the first week to the last. She has been selecting `opus` and assuming that it stays put.

It doesn't have to. `opus` is a model alias, a short name that selects a model without a version number, and Claude Code's aliases update over time. Leila has two ways to pin a version.

The first is to use the model's full name in place of the alias:

```bash
claude --model claude-opus-5-5
```

The second is to set the alias's environment variable. For the `opus` alias that variable is `ANTHROPIC_DEFAULT_OPUS_MODEL`.

At the start of a lesson she can run `/status` to see which model the session is on.